`office_agent.assistant_response` is a log record that Claude for M365 add-ins send to an OpenTelemetry collector delivered by an administrator-managed settings document, such as the Claude for Government one. It is sent for each completed model call whose reply contains text, provided the administrator selected the Claude's responses category. The record carries `event.name`, the reply as `response` and `response_chars`, `model`, `request_id`, and the same surface, session, member, and organization attributes as its model call. Selecting the category also records the reply as `response` on each model call's span.